After a successful connection test, an engineer at a podcast-hosting service marks his AWS policy change as fully verified. His exception names only one group of Anthropic callers, those starting with `anthropic-storage-broker-`.

The passing result doesn't prove that much. He is configuring customer-owned storage on Amazon S3 for Enterprise Frontier Safeguards (EFS), in beta on Claude Platform, which keeps data in a bucket in your own cloud account. A narrower AWS organization policy exception must allow `sts:AssumeRole` and `sts:SetSourceIdentity` from IAM roles in Anthropic's account with either prefix, `anthropic-storage-broker-` or `anthropic-review-broker-`. **Test setup** in the Claude Console never tries the setup's `review` role, so success says nothing about whether `anthropic-review-broker-` callers get through. He needs to add that prefix to the exception and confirm its coverage by reading the policy.